**How do I tell whether a Claude model on Amazon Bedrock will work with zero data retention before I change anything?**

Look at the model's `allowed_modes`. When you set up an AWS account to offer zero data retention (ZDR) to end customers, you eventually set its retention mode to `none`, which makes Bedrock block any model that would store requests or responses. Before that, send the request under "Check a model's effective mode and allowed modes" in AWS's data retention guide for each model you use. Only the `bedrock-mantle` endpoint has it.

If `allowed_modes` includes `none`, the account can use that model with ZDR. If `none` is missing, leave the mode alone and contact your Anthropic account team. An account or project that serves Claude Fable shouldn't change its mode either, because `none` can block Claude Fable.